A developer at a furniture retailer is building a side panel for support agents. Agents switch between customer engagements, and notes typed for one customer must not appear under another. She wants a worked example before writing her own.

One exists in the Zoom plugin, a partner-built Claude plugin in the anthropics/knowledge-work-plugins GitHub repository. The plugin's contact-center skill includes a web example titled "Engagement-Aware State", stored at `skills/contact-center/web/examples/app-context-and-state.md`. It shows a Zoom Contact Center web app holding separate state for every engagement, with each engagement identified by its engagement ID.

That design fits her problem because notes and form drafts belong to an ID instead of sitting in one shared variable. The example loads the current engagement at startup, follows changes of engagement through an event listener, and removes the current engagement's state when its status becomes `"end"`.